# Detection and triage in the oncall-kit: who does what

Anthropic's oncall-kit (a reference implementation, not maintained) divides on-call work among the team's alerting tool, Claude and humans. Its `templates/routines.md` states the boundary in bold: "Claude is never in the detection path".

| Job | Owner |
|---|---|
| Firing alerts into alert channels | Existing deterministic alerting (PagerDuty or equivalent), which stays the source of truth |
| Paging people for page-worthy alerts | The same tool, directly, exactly as before |
| Watching alert channels and triaging what fires | Claude, through routine 2 |
| Proposing and tuning alert rules | Claude |
| Installing alert rules | Humans, always |

**Triage.** Routine 2, the alert-watch instruction, tells Claude to run the triage skill (a markdown instruction file in the repo) when a new alert lands, to correlate across channels first, and to post the diagnosis in the alert's thread. Alerts that arrive together or relate to an open incident get one diagnosis naming every alert it accounts for, never a post apiece. Fixes are proposed only, and nothing is executed.

**Detection.** Here Claude's part is limited to propose-and-tune: starter rules for new services, and coverage gaps and tuning drawn from the post-incident loop. People install the rules in the real alerting tool, where they cannot die silently.

**New services.** Because detection is always deterministic, no standing routine covers a new service. The team instead asks Claude, before or at launch, for conservative, paste-ready starter rules whose thresholds come from the closest existing service's mined values plus standard defaults. After a human installs them, the post-incident loop tunes them from the first real incident onward, using triage's question "would a rule have caught this earlier?" and the alert-coverage report.